**I'm looking through the skills in Anthropic's claude-for-legal repo. What is matter-workspace in the product-legal plugin for?**

The `matter-workspace` skill belongs to the product-legal (Product Counsel) plugin in the `anthropics/claude-for-legal` GitHub repository, and its job is to manage matter workspaces. A matter workspace holds the context of one client or engagement apart from every other, so that what belongs to one matter doesn't leak into another. The skill describes itself as "the thin file-management layer" that makes this separation hold. Its intended users are practitioners in private practice who serve multiple clients, whether they work solo, at a small firm or at a large firm.